A Java tool loop reaches its end only if ordinary turns are left alone. In the Claude API's tool runner (beta), an untouched turn with tool calls is appended automatically, and an untouched turn with none makes the loop exit. Replacing the parameters interrupts this: the yielded message is discarded and the new parameters go out instead. To preserve convergence, guard the call to `runner.setNextParams()` with a narrow check, for instance that the stop reason is `max_tokens`, and let every normally completed response pass without mutation.